**Q: Claude usage report, standard tier only. Which parameter?**

Use `service_tiers[]`. On the `usage_report/messages` endpoint of Anthropic's Admin API (the report of token usage for your organization), this array query parameter limits results to the service tiers you list. Passing `["standard"]` keeps standard-tier usage and leaves the other tiers out. Spell the name in the plural and keep the brackets. In Python with `requests`, the parameters look like this, with `start` and `end` as UTC datetimes:

```python
params = {
    "starting_at": start.strftime("%Y-%m-%dT%H:%M:%SZ"),
    "ending_at": end.strftime("%Y-%m-%dT%H:%M:%SZ"),
    "service_tiers[]": ["standard"],
    "bucket_width": "1d",
}
```

Send them in a GET request to `https://api.anthropic.com/v1/organizations/usage_report/messages`, authenticated with an Admin API key (format `sk-ant-admin...`) in the `x-api-key` header.